A museum curator asks why the cataloging assistant gave a 1920s poster the wrong date. The lone developer on the collections team starts sketching a small web page that would print the assistant's steps in order, just to answer questions like this one.

That page is unnecessary for an agent built on Claude Managed Agents (beta). The Claude Console has a session viewer, which shows what an agent did in a session. The developer opens the session that handled the poster and looks through the agent's activity there.

The record is available as long as the session exists: session history is kept until the session is deleted, and archiving keeps it. The viewer suits a question about one session. When sessions are too long for a person to read, an optional offline review job, which the developer runs and which has Claude read each session's events, is the better tool.